Claude Platform OAuth (beta) fits products whose users already use Claude. It helps when those users should be able to sign up without creating a new password, or when their own organization should pay for their usage. It isn't needed for every integration: a product that calls Claude for itself, using its own organization's credentials, has no need for an OAuth app. Because the service is prerelease, it might not be suitable for production use.